**I keep pasting our build commands and coding style into every prompt I send my Claude Agent SDK agent. Is there a better way?**

Move that material into files. The Claude Agent SDK treats `CLAUDE.md` and `.claude/rules/*.md` as persistent project context, which is the right home for coding conventions, build commands, architecture decisions and standing instructions. The SDK puts them into context at session start when `"project"` is among your setting sources, the option that selects which filesystem settings load. That option is `setting_sources` in Python and `settingSources` in TypeScript:

```python
from claude_agent_sdk import ClaudeAgentOptions

options = ClaudeAgentOptions(setting_sources=["project"])
```

Your prompts can then describe only the task, and the agent still follows the project's conventions. Leaving the option out also works, since omitting it is equivalent to `["user", "project", "local"]`.